**Q: Streaming with Resumable Messages, and my chat UI prints some text twice after a resume. Should I just drop the repeated deltas?**

Drop them from the display only. In Resumable Messages (beta on the Claude Platform), a stream delta can be marked `replayed: true`. When you get such a delta and you have already shown that output, skip it in the display. If you haven't shown it yet, the reason to skip doesn't apply.

The code that assembles the content block follows a different rule: build the block from every delta, including the ones marked `replayed: true`. Put the check in your rendering step and leave the block-building step unfiltered.